**Claude Fable 5.2 thinking blocks after a switch to Claude Opus 5**

Thinking blocks produced by Claude Fable 5.2 can't be read by Claude Opus 5. When a router or fallback moves a Messages API conversation from `claude-fable-5-2` to `claude-opus-5`, the turns following the switch run without those blocks. The API removes them before the model receives them, the request still succeeds, and the dropped blocks aren't billed. The opposite move keeps reasoning, because Claude Fable 5.2 does read Claude Opus 5's blocks.